`claude-fable-5-2` is the model ID for Claude Fable 5.2, which holds the "most capable" position among Claude models on Claude Platform. Its intended uses are demanding reasoning and long-horizon agentic work. Input is billed at $8 per million tokens and output at $40 per million tokens. Before selecting Claude Fable 5.2, an organization that uses zero data retention should check the data retention requirements.